# Quick or Full Setup in legal-builder-hub: A Comparison

The `legal-builder-hub` plugin, kept in the anthropics/claude-for-legal repository, onboards users through its cold-start-interview skill. The interview begins with a short preamble explaining that the plugin is for finding, installing and managing community-contributed legal skills. Anyone who wants a practice-area workflow is told to install one of the `legal-*` plugins directly, and the preamble points to `/legal-builder-hub:registry-browser` for seeing what is out there. It then asks the user to choose between two setups.

**Quick setup (about 2 minutes).** This path collects the user's role and practice area(s). It also supplies working defaults for three things: the registry watchlist, the update cadence, and an allowlist that is permissive by default. The skill tells Claude to ask nothing beyond role and practice area(s) and to mark every other field in the config with `[DEFAULT]`.

**Full setup (about 15 minutes).** The longer path adds a starter pack of skills calibrated to the user's practice. It records update notification preferences and an industry/team-size signal that feeds recommendations. It also writes a trusted-sources policy to `allowlist.yaml`, covering registries, publishers and licenses seeded from the user's deployment context.

The two paths differ most on trusted sources and on recommendations. A quick setup leaves the allowlist at its permissive default, while a full setup produces a policy drawn from the deployment context. The calibrated starter pack likewise belongs to the 15-minute path.

Choosing quick does not close off the longer interview. Two commands remain available afterward:

```
/legal-builder-hub:cold-start-interview --full
/legal-builder-hub:cold-start-interview --redo <section>
```

The first runs the whole interview, and the second repeats a single part of it.